An accounting firm's developer, Rahul, wants a report that separates the capabilities Anthropic supplies to an agent from those his team packaged, along with which revision of each is attached. He began by guessing from naming patterns.

No guessing is needed. In Anthropic's sample response for Create Agent (`POST /v1/agents`, in the Claude API's Managed Agents beta, header `anthropic-beta: managed-agents-2026-04-01`), each entry in the `skills` array has a `skill_id`, a `type` and a `version`:

```json
"skills": [
  {"skill_id": "xlsx", "type": "anthropic", "version": "1"},
  {"skill_id": "skill_011CZkZFNu9hAbo3jZPRgTmx", "type": "custom", "version": "2"}
]
```

The `type` value is `anthropic` for an Anthropic skill and `custom` for a custom skill, so Rahul groups on that field. A skill's `version` is a string such as `"2"`, unlike the agent's own `version`, which is a number.